**Briefing: the prompt generator in the Anthropic Console**

**What was announced.** On May 20, 2024, Anthropic announced that developers could generate production-ready prompt templates in the Anthropic Console, its developer console. A prompt template is a reusable prompt with input fields for custom data. The user describes what they want to achieve, and Claude writes the template using prompt engineering techniques such as chain-of-thought reasoning, in which a model gets room to collect its thoughts before it answers.

**Who it is for.** Anthropic designed the feature for two groups. People who are new to prompt engineering get help producing an effective prompt, and experienced prompt engineers save time. The announcement advised that the best results come from giving the generator detailed information about the task and about how the output should be formatted.

**Stated limits.** Anthropic acknowledged that generated prompts do not always produce perfect results. Its claim about quality was narrower: the generated prompts often outperform prompts written by hand by people who are new to prompt engineering. Because the templates are editable, a user can quickly tweak one for better performance.

**Customer evidence.** The announcement quoted Spencer Fox, Principal Data Scientist at ZoomInfo. Fox said the feature "highlighted techniques I hadn't been using to boost performance." He also reported that ZoomInfo built a new RAG (retrieval-augmented generation) application and reached MVP (minimum viable product) in just a few days, with the time taken to refine prompts cut by 80%.